A choir's membership site needs one thing: a rehearsal sign-up form. The volunteer maintaining it uses a coding agent on Claude Fable 5.1 and wants exactly that form, with no smaller substitute and no reorganized stylesheet alongside it.

A system prompt addition for Claude Fable 5.1 fixes the scope in its first lines:

```text
# Delivering work
The user's request — or the plan they approved — sets the scope, and the scope is the deliverable: don't quietly narrow, widen, or swap it.
```

Its closing paragraph deals with extras. Cleanup, documentation the task didn't call for, or a change to a file the task didn't require is offered as a suggestion at the end and left unmade, so the messy stylesheet gets a mention only. Risky or destructive actions, and anything clearly beyond what the request implies, still wait for the volunteer's go-ahead. The block is recommended together with the autonomy block, which begins "You are operating autonomously."